A coffee roaster's sales staff ask Claude about green-bean inventory held on an internal server, and the developer has filed the connection's root certificate under "renews itself." For a Claude Enterprise MCP tunnel, that assumption is wrong. The tunnel stack doesn't renew the tunnel's certificate authority (CA), and requests fail once the CA expires, so someone has to schedule the replacement.

The deadline depends on what was supplied at deployment. In general, the replacement must be finished before the CA's expiry date. If the team supplied a CA and its key (`caSecret` in Helm values, or `--ca-dir` on the Docker Compose `setup` service), it must be finished more than 90 days before that date. The roaster did supply its own CA and key, so the developer sets the calendar reminder well ahead of the 90-day mark.